**Forum answer: "Can short-lived workers serve custom tools for a Claude Managed Agents session with async tools?"**

> We create sessions with `async_tools={"type": "enabled"}`. Our workers start on a webhook, do one job and exit. Is that enough?

It isn't enough if the webhook is your only trigger. With async tools, a Managed Agents session stays `running` while other work can continue, so `session.status_idled` might never be delivered for a call that waits on you. Add a component that holds a stream open, or one that lists the events of your `running` sessions, and let it hand calls to workers.

Look for tool-use events in what it reads. The agent issues calls from scripts that it writes and that run on Anthropic's servers. No event contains a script, but each call that runs has its usual events. Route them on `evaluated_permission`:

- `allow` on `agent.custom_tool_use`: start the tool.
- `deny` on `agent.custom_tool_use`: don't run it.
- `ask` on any tool-use event: allow or deny the call. For a custom tool that you allowed, start it when the server echoes the confirmation.

Short-lived workers forget everything on exit, which makes a durable record important. In storage that outlives the worker, write the call's event ID before starting the call, and write the result before sending it:

```python
{
    "type": "user.custom_tool_result",
    "custom_tool_use_id": call.id,
    "content": [{"type": "text", "text": text}],
    "is_error": False,
}
```

If you began with "Reference: Custom Tool Loop" from the Python or TypeScript README, note that it is compatible with async tools but stores no record of calls. Unless repeating your tools does no harm, that part is yours to add.